The on-demand compaction beta of the Messages API, released on the Claude API on September 14, 2026 with the `compact-2026-09-04` header, replaced messages with a summary held in a signed `compaction` block. It also let developers keep recent turns word for word, placed after that summary. For the thinking inside those kept turns there was a condition: it can stay valid on models with preserved thinking.